A chart went flat on the operations page of a sports commentary app. It was fed by one special message picked out of Claude's streamed replies from Amazon Bedrock, and it stopped updating when the app adopted the `anthropic` Python SDK 1.x.

Bedrock streaming changed in 1.x: event types that the SDK does not know are skipped, where 0.x yielded them to the caller. The only known case is the `amazon-bedrock-invocationMetrics` frame, which is the message the chart read.

The consequence depends on what the code did with that frame. Code that consumed invocation metrics, like this chart, loses them on 1.x, and the SDK asks such users to open an issue. The team should treat this as a decision to raise during the upgrade. Code that merely filtered the frame out has nothing left to filter and can be deleted.